**Before I move an agent from Claude Sonnet 5 to Opus 5.6: will my activity feed keep working?**

*It prints every `text` block between tool calls. If that breaks, I'd get an exception, right?*

No exception will warn you. Claude Sonnet 5, like Claude Opus 5, 4.8, 4.7, 4.6, 4.5 and 4.1, returns all text between tool calls in `text` blocks. Claude Opus 5.6 does that only for short text. Anything longer than a sentence or two moves into `thinking` blocks, which are empty by default, so your feed can lose that content with no error.

Set `display` in the `thinking` object to `"summarized"` or `"updates"` (beta, requires the `thinking-display-updates-2026-08-18` header) to receive summaries. Then render each `text` block and each non-empty `thinking` block in order.